**Suppose `evaluated_permission` on a Claude Managed Agents custom tool call is something my code doesn't recognize. Run it anyway?**

Don't. Anthropic's TypeScript reference loop (`@anthropic-ai/sdk` 1.19.0 or later) raises an error for that call and the process exits. It looks first at the state recorded from confirmations and results, then falls back to the call's `evaluated_permission`:

```typescript
const state = states.get(call.id) ?? call.evaluated_permission;
if (state === "ask") return confirm;
if (call.type !== "agent.custom_tool_use" || state === "deny" || state === "closed") return;
if (state === "allow") return run;
return () => Promise.reject(new Error(`Not running ${call.id}: its permission is ${state}`));
```

`confirm` prompts for approval and `run` executes the tool. An `allow` triggers execution only for `agent.custom_tool_use`. Denied calls, closed calls and non-custom calls that aren't in `ask` need nothing from the client.